**Budgeting requests when one key reads compliance and plugin data**

A job that lists Claude Enterprise plugins, versions and marketplaces with a Compliance Access Key might be expected to use up Compliance API request capacity, given the credential involved. It doesn't. Those reads go to the Plugins API, which the key can call while the Compliance API is on and it holds `read:compliance_org_data`. The limits to plan such a job around are the Admin API's rate limits.